A chess-commentary app passed its eval at `low` effort, which means the next cheaper Claude model tier is worth trying. The developer plans to change the model name, leave the rest of the request alone, and deploy.

The rest of the request is where the risk sits. The existing code sends a `thinking` configuration written for the current model, and a cheaper tier may reject it. Default effort and the supported effort range also vary by Claude model.

Before switching, the developer confirms which parameters and effort levels the target tier supports, checks the `thinking` configuration against them, and reviews the target model's breaking changes. Effort is then reset to the new tier's default, and the sweep runs down from there against the eval. For a tier with no `effort` support, the single default is the only setting to evaluate.